**A draft and a deploy result, in no fixed order**

Comparing console output word for word with an earlier run won't work for the background-deploy example in Claude Managed Agents, which is in beta. One run may show the release note draft first, and another may lead with how the deploy went. The text also comes out differently each time, and the two items are usual rather than guaranteed. What appears on screen is the set of messages from the example's `claude-opus-5-6` release agent, which the Python async tools tutorial client prints from `agent.message` events on the session's event stream.